Task budgets, offered in beta on the Claude API under the header `task-budgets-2026-03-13`, are worth adding in three cases. The first is wanting a model such as claude-opus-5-5 to regulate its own token spend on a long-horizon task. The second is having a predictable cost or latency ceiling per task to enforce. The third is wanting a graceful finish as the budget nears its end. They work best in agentic workflows where the model makes multiple tool calls and decisions before it finalizes its output and waits for the next human response.